**Q:** My coordinator has no tool starting with `ant__`, only one of its helpers does. That can't block session creation, right?

**A:** It can. Claude Managed Agents (beta) refuses a new session with a 400 when a custom tool named `ant__...` appears on any of these:

- the session's agent, after any overrides
- an agent in its roster, the agents that the coordinator delegates to
- an agent in `workflows.predefined_agents`, the listed agents for dynamic workflow runs

A helper in either list is enough to cause the refusal. Existing sessions go on. To fix it, update the helper and send `tools` with no `ant__` name, renaming or removing the tool. That is the only kind of update such an agent accepts.